# What a skill is in the Claude Agent SDK

An Agent Skill gives Claude a specialized capability that it calls on when the task at hand makes it relevant. In the Claude Agent SDK, for both Python and TypeScript, a skill is packaged as a file named `SKILL.md`. That file carries instructions and descriptions, and the skill can come with optional supporting resources.

## A skill is a file in a directory

Each skill lives on the filesystem, in a directory of its own. A typical path is `.claude/skills/<name>/SKILL.md`, where `<name>` stands for the skill's directory. A project with two skills therefore has two directories under `.claude/skills/`, each holding one `SKILL.md`.

## Loading happens in two stages

The SDK reads skills from the filesystem locations that the setting sources govern. The option is spelled `settingSources` in TypeScript and `setting_sources` in Python. After those filesystem settings load, the work is split in two:

1. At startup, the SDK discovers skill metadata in the user and project directories.
2. When Claude invokes a particular skill, the SDK loads that skill's full content.

So a session begins knowing which skills exist, and the complete body of a skill arrives only at the moment of use.

## Two routes to running a skill

A skill in an Agent SDK session can start in either of these ways:

- **Model-invoked.** Claude decides on its own, from the context of the conversation, that a skill applies and uses it.
- **User-invoked.** You dispatch the skill directly by putting `/<name>` in a prompt.

The first route suits an agent that should pick its capabilities as requests come in. The second suits a program that already knows which skill it wants to run.